**The `claude_project_document_access_failed` activity type**

`claude_project_document_access_failed` is an activity type returned by the Claude Compliance API endpoint `GET /v1/compliance/activities`. It records that an attempt to access a document in a Claude project failed. The activity includes `claude_project_id`, the tagged ID of the project that the request targeted. Its `claude_project_document_id` field, the tagged ID of the document the request tried to access, is optional and nullable, and it is absent when the request did not carry a well-formed document identifier.